On Claude Platform on AWS, the browser sign-in `ant auth login` has no role. Requests from the Anthropic CLI (`ant` 1.42.0 or later, newer still for `ant apply`) carry SigV4 signatures made from what the AWS default credential chain turns up, be it a role, SSO, `AWS_PROFILE` or environment keys. All commands, `ant apply` among them, travel to the AWS gateway. Two variables turn this on:

```sh
export AWS_REGION="<region>"
export ANTHROPIC_AWS_WORKSPACE_ID="<workspace id>"
```

Passing `--aws-region` and `--aws-workspace-id` is the alternative.